Asset Turnover is a must-have when comparing Manufacturing/Industrials companies, alongside EBITDA Margin and CapEx/Revenue, but it is skipped, together with inventory metrics, for Software/SaaS peers. The reverse holds for Rule of 40 (growth % plus margin %): required for SaaS with Revenue Growth and Gross Margin, omitted for industrials along with other SaaS metrics. Optional SaaS additions are annual recurring revenue (ARR), Net Dollar Retention and customer acquisition cost (CAC) Payback; optional industrial ones are return on assets (ROA), Inventory Turns and Backlog. The lists come from the comps-analysis skill in Anthropic's financial-services GitHub repository, market-researcher plugin.